**Design note: who actually wrote the `user` message?**

In a Claude API application with async tools, the `user` role can carry content that no user authored. Async tools are tools whose results may arrive much later than their calls, and a result that arrives this way is a late result. Two cases need design rules.

**Messages that hold only late results.** Once Claude has ended its turn, the application can send a `user` message made up of nothing but late results. Claude may respond with a risky call such as a refund. Approval logic that reasons "a user message came before this call, so the user agreed" is wrong here, because the user didn't write that message. It must never count as consent to a risky call in Claude's next response.

The late results in that message are also untrusted content. The same holds for a call's first result and for the output of every other tool while a call runs. All of it stays in `tool_result` blocks, and none of it is moved into a `system` prompt or a plain user `text` block.

**Outside text in a user turn.** An application may relay someone's message, or a user may paste a log. While an async call is pending, Claude may read that text as the call's result, even in an application that sends results strictly through `tool_result` blocks. For text that the application relays, two rules follow: the code labels where it came from, and it isn't sent as a standalone `user` message.

Labels only lower the risk. Whether a deploy, refund or payment proceeds can't depend on Claude reading such text correctly, so the application's code makes that decision.